"Put new API routes in src/api/handlers, one per file" can be verified by looking at where the files ended up. "Follow best practices for API routes" cannot, because even its author may not know exactly what it means, and Claude is in no better position to judge compliance. Vagueness of that sort is the reason most rules fail. Being able to tell at a glance whether the result is right is the bar for every rule in CLAUDE.md, the file that gives Claude its guidance in Claude Code.